Reading the logs of her greenhouse-control agent, Amara spots a pattern. Claude reasons at length when a grower reports wilting tomatoes, then calls the humidity sensor, the soil probe and the vent controller with no reasoning between the readings. Her requests to the Claude API set a fixed `budget_tokens`.

That is how extended thinking, the deprecated fixed-budget setting, behaves by default: Claude thinks once, at the start of the turn. To get thinking after tool results, called interleaved thinking, Amara sends the `interleaved-thinking-2025-05-14` beta with her request.

The beta works only on certain models, so she must confirm that hers is among those where interleaving works. One exclusion is explicit. Claude Opus 4.6 (`claude-opus-4-6`) ignores the beta, so if her agent runs on that model, she should switch to adaptive thinking (`thinking.type.adaptive`) to get reasoning after each sensor reading.